`Anthropic.dll`, the assembly of the Anthropic C# SDK for the Claude API, can be searched from a shell to find class and property names quickly:

```bash
strings ~/.nuget/packages/anthropic/*/lib/*/Anthropic.dll | grep -i <term>
```

The search has a blind spot. Wire-format field names, meaning the snake_case names such as `output_tokens` or `stop_reason`, do not appear in the output, because the DLL stores them differently.